**`ant beta:worker run` versus an SDK entrypoint**

`ant beta:worker run` is the `ant` CLI entrypoint for a per-session sandbox image in self-hosted Claude Managed Agents (beta). It handles one session and exits. Replace it with an SDK entrypoint in two cases: when the sandbox must serve custom tools, and when it must use non-default memory sync settings. The replacement constructs `EnvironmentWorker` and calls `handle_item()` in Python, `handleItem()` in TypeScript, or `HandleItem()` in Go. That method reads the same `ANTHROPIC_*` variables that a spawn script forwards.